**Q: I think the Felt Maps plugin has just one upload tool and nothing for web addresses. Did I get that right?**

That undercounts it. The Felt Maps plugin for Claude, which connects Claude to the Felt GIS platform, lists four tools for uploading and importing. Two have upload in the name: `upload_contents_to_map` and `prepare_file_upload`. The other two refer to URLs: `import_layer_from_url` and `refresh_url_layer`. The plugin's listing on the Claude marketplace names file upload among the things the Felt MCP server lets Claude do, and it shows these four tools by name in its tool list.